A rejected ad wastes days, so content that platforms commonly restrict is worth catching before an ad is submitted. Before-and-after imagery, health claims and personal attributes are restricted on most ad platforms, according to the ad copy reference that Anthropic wrote for the ad-manager skill in its Small Business plugin. The warning appears there under the heading rule "Watch platform rules."